**`subject_prefix` plus `condition`: two layers for an IAM role**

`subject_prefix` and a CEL `condition` work together to harden a Claude API Workload Identity Federation rule for an AWS IAM role. The prefix is set to the full role ARN with no trailing `*`, which keeps other roles in the account from matching:

```json
"subject_prefix": "arn:aws:iam::<account>:role/<role-name>"
```

The `condition` matches the `aws_account` field of the token's `https://sts.amazonaws.com/` claim. It pins the account ID and acts as a second check against a misconfigured prefix.